Omar wrote a small HTTP wrapper that always attaches a workspace header and drops a region into the address, because his first target was AWS. A new customer, a museum with a visitor-guide agent, runs on Google Cloud, and he is deciding what the wrapper should do there.

The Managed Agents Update Agent request on Google Cloud (Anthropic managed) is laid out differently. Both the project and the workspace ID go in the URL path, the location is `global`, and the request sends no `anthropic-workspace-id` header. The ordinary API path `/v1/agents/$AGENT_ID` is appended after `/invoke`:

```
https://claude.googleapis.com/v1/projects/$ANTHROPIC_GOOGLE_CLOUD_PROJECT/locations/global/workspaces/$ANTHROPIC_GOOGLE_CLOUD_WORKSPACE_ID/invoke/v1/agents/$AGENT_ID
```

For this customer, Omar builds a prefix that ends at `/invoke`, adds the agent path to it and skips the workspace header. The beta header `anthropic-beta: managed-agents-2026-04-01` stays.